`ant__` became off limits as the beginning of a custom tool name in self-hosted Claude Managed Agents releases after 0.17.0, and an agent that has such a tool can't start sessions. The remedy is a new agent version in which the tool has a different name. Coordinators and clients must then be pointed to that version. Clients should handle the old name and the new name side by side until existing sessions end.